`client.getChatClient()` returns the chat client, according to the Zoom plugin's Video SDK for Web reference. The `chat-on` event signals that chat is ready. `send()` delivers text to everyone, `sendToUser()` delivers a private message to one user, and `chat-on-message` carries incoming messages with `message`, `sender` and `timestamp` in its payload.

```javascript
const chatClient = client.getChatClient();

chatClient.on('chat-on', () => {
  console.log('Chat is ready');
});

await chatClient.send('Hello, everyone!');
await chatClient.sendToUser(userId, 'Private message');
```